**What is a "user profile" in the Claude API, and is it only for individual people?**

I'm building a product on Claude and keep seeing this term. My customers are mostly businesses.

**Answer:** Businesses count too. On Claude Platform, a user profile represents one of your end customers, meaning a person or a company that uses Claude through your product or platform. It lets Anthropic distinguish that customer's requests from your own requests and from those of your other customers.

The need comes from how traffic reaches Anthropic. When customers use Claude through something you built, every one of their requests arrives under your organization. A user profile is what separates that shared stream by customer. If your platform serves two companies, for example, you would create one user profile for each company.